**Project workflows in a monorepo**

`.claude/workflows/` directories can exist at several levels of a monorepo, letting Claude Code dynamic workflows (scripts that orchestrate subagents) live beside the package they apply to. Saving to the project location writes to the closest `.claude/workflows/` that already exists between your working directory and the repository root, or to the repository root if none exists yet. Loading covers every `.claude/workflows/` along that path. If more than one defines the same name, Claude Code runs the one closest to the working directory.